**Why a RAG retriever can miss the exact term in a query**

A query sometimes depends on one precise term, and the retrieved results don't contain it. In a retrieval-augmented generation (RAG) pipeline, this happens when retrieval looks at what text means and not at whether the exact words match. The method with this behavior is semantic search, and Anthropic's Claude with Google Cloud's Vertex AI course notes that it doesn't always give the best results on its own.